**Juno's progression: achieved, under way and intended**

Anthropic's case study of Juno, the Claude-based AI health assistant for people with chronic illness, covers work at three stages.

**Achieved: better next-day retention.** Juno's onboarding collects about 50 slides of personal history. Once Claude Opus could read that full onboarding in a single pass through its large context window (the amount of input a model can take in at once), the company saw next-day retention rise by 10%.

**Under way: an interface that changes by condition.** Juno is moving toward generative UI, a user interface that reshapes itself per condition. For endometriosis, that means a section for period tracking. For POTS, it means live blood pressure tied to energy. The motive is that a generalist app can stretch only so far, or as co-founder and CEO Marshall Gould said, "The more that you do, the less useful the app becomes."

**Intended: a shorter path to diagnosis.** Juno wants to compress the time that patients spend undiagnosed. Its method is to take three inputs, which are a long medical history, lab results and daily conversation, and structure them into something a doctor can read in a page. Gould stated the target in these words: "We want to take the average time to diagnosis from 7.6 years down to just a couple of months, if not days." The 7.6-year baseline is the average that studies have found for rare conditions in the U.S.